**Q: When I click Run check and connect in the Claude Tag console, what requests actually hit my gateway?**

The console's connection check posts to the gateway address twice, each time with an empty body. One request carries a token for a control agent in your organization, and it must get a 2xx response. The other carries a token whose subject names another organization, and it must get 401 or 403. Both probes need the expected answer for the check to pass. The code of the Claude Tag gateway sample (anthropics/claude-tag-wif-gateway-sample) calls this check the registration test, and the sample answers it from its readiness route at the root.